**I've been copying Conference Room Connector paths out of the Zoom plugin's examples folder. That's the right place to get path names, isn't it?**

No. In the Zoom plugin from Anthropic's knowledge-work-plugins repository, the `../examples/` folder is meant for orchestration patterns, and the Conference Room Connector reference (`skills/rest-api/references/crc.md`) says explicitly that the examples are not the canonical source of path names. The file to use for endpoint discovery and inventory is `crc.md` itself. According to that file, its methods and paths are generated from the `paths` object of the official Zoom API Hub document. A sensible split is to take the exact method and path from `crc.md` and consult the examples for how to combine calls.